**Do I really have to host a `marketplace.json` somewhere just to list a few Claude Code plugins?**

No. The `settings` marketplace source type lets you skip hosting. It carries the catalog inline, in a `plugins` field, and no hosted file is involved. You write it yourself under `extraKnownMarketplaces`, the setting that maps marketplace names to source objects; `claude plugin marketplace add` doesn't produce this type.

Two rules govern the source's `name` field. It must equal the `extraKnownMarketplaces` key the source sits under, so a key of `your-marketplace` needs a `name` of `your-marketplace`. It also can't be one of the reserved marketplace names, such as `claude-plugins-official`.